`read_skill_uri()` and `read_directory()` appear among the illustrative Python client wrappers in the non-normative SDK guidelines of SEP-2640, the Model Context Protocol (MCP) Skills Extension created 2026-04-23. `read_skill_uri()` wraps `resources/read` and works regardless of enumeration, so the skill need not have been listed. `read_directory()` wraps `resources/directory/read`, the optional method that lists a directory resource's direct children and that only servers declaring `directoryRead` receive.

```python
content = await client.read_skill_uri(
    "skill://acme/billing/refunds/SKILL.md")      # wraps resources/read
entries = await client.read_directory(
    "skill://pdf-processing/templates")           # wraps resources/directory/read
```